**The next step can't run without the tool result**

Picture an order workflow on Claude Fable 5.2 that cannot continue until a lookup tool has been called on the current turn. An instruction in the `user` turn is the ordinary replacement for forced tool choice, but a hard requirement belongs somewhere else. Appending it after the newest `user` turn leaves earlier turns intact, so their cache hits and thinking blocks stay valid. The vehicle is a mid-conversation system message (`role: "system"`), on the platforms where that feature is available.